# Questions and answers: getting a first MCP app widget on screen

These answers come from the `build-mcp-app` skill in the `mcp-server-dev` plugin, published in Anthropic's `anthropics/claude-plugins-official` repository.

**What makes a widget appear at all?**
Claude calls a tool that declares `_meta.ui.resourceUri`. The host then fetches the HTML resource and mounts a new iframe for that call. Inside it the script registers handlers and runs `await app.connect()`, after which the host delivers the tool's return value through `ontoolresult`. The widget renders, the user interacts with it, and it can respond with `sendMessage`, `updateModelContext` or `callServerTool`.

**Why is there only a blank rectangle?**
The listed cause is a CDN `import` of ext-apps. That import triggers transitive SDK fetches and is blocked. Inline the `ext-apps/app-with-deps` bundle instead; the skill's `iframe-sandbox.md` file describes the pattern.

**The HTML was fixed, so why does Desktop still show the old version?**
Desktop keeps UI resources in a cache. A full quit (⌘Q) followed by a relaunch is needed, and merely closing the window is not enough.

**Where do the errors show up?**
Violations of the iframe's Content-Security-Policy are written to the iframe's own devtools console. Open that one rather than the console of the main app.

**How does a slow tool report that it is still working?**
For long-running operations the server should emit progress notifications. The client supplies a `progressToken` inside the request's `_meta`, and the server sends each notification against that same token.